**Q: One of our clients resells Claude to its own users through our promptable offering. We're adding EFS and I'm unsure how to set up profiles for them compared with our ordinary clients. Help?**

That client needs two user profiles. Under Enterprise Frontier Safeguards (EFS), a user profile is what your requests are attributed to, and you send its ID on each request. For a promptable offering, each end customer (a customer you offer EFS to) gets a single user profile of its own. The count rises to two when the end customer serves Claude to its own customers, as your reseller does.

Your ordinary clients get one each. Don't pool any of them: a promptable offering's traffic must not be sent under a shared user profile that covers several end customers.